Searching for jobs and retrieving details in Verisk's XactRestore is covered by three tools that Claude can use: `SearchRemodRestorationRoofingJobs`, `GetRemodRestorationRoofingJobDetails` and `GetRemodRestorationRoofingOptionDetails`. Projects have a search tool, `SearchRemodRestorationProjects`, and a creation tool, `CreateRemodRestorationProject`. Together they form the job and project group of tools in Verisk XactRestore, a Claude marketplace plugin built for restoration and remodeling professionals.